DataHub's MCP server can trace data lineage at two levels of detail: the table level and the column level. Two tools in the DataHub plugin's tool list in the Claude marketplace carry lineage in their names:

```
get_lineage
get_lineage_paths_between
```

Lineage tracing is one of several capabilities that the listing describes, alongside search and the surfacing of real SQL queries.